Finding a customer's Claude usage billed to you suggests two checks in a Claude Platform Linked billing (beta) app. One is the token lookup: if it returned nothing and the code built an Anthropic SDK client anyway, the SDK might have used your own credential. The other is the environment: the `ant` CLI, and SDK clients that take the customer's access token from `ANTHROPIC_AUTH_TOKEN`, send an API key instead whenever `ANTHROPIC_API_KEY` is still set.